The NVIDIA OpenShell quickstart for Claude Managed Agents, part of `anthropics/claude-quickstarts`, is a demo that runs each session's tools in a policy-governed sandbox on your own machine. Skills and memory stores are both outside what it covers. Its advice for skills is to bake the skill files into the sandbox image. For memory, it refers readers to `docker-memory`, a sibling quickstart at `../docker-memory/` relative to the OpenShell directory.